Discard, the option that applies when a person switches branches in Claude Desktop's Code sessions, changed in v18.57950.1, released on 2026-12-08. From that version, Discard moved new files to the Trash. In earlier versions it had deleted those files. The change concerned new files at the moment of a branch switch.